**What do I actually gain by choosing the longer setup in the litigation-legal plugin?**

The full setup of the plugin's `/cold-start-interview` skill takes about 15 minutes, against 2 for the quick one, and it adds details from your real practice. Those are your severity × likelihood bands for rating risk, your outside-counsel roster, a house brief style drawn from a seed brief (an example brief you supply), your privilege-log format, demand-letter templates and landscape notes. One item depends on your role: in-house counsel add a settlement-authority ladder, while solo practitioners add fee economics. The quick setup leaves risk calibration, house brief style and privilege conventions on working defaults.